Red lines fill the log of a board-game rules assistant right after its developer begins sending a list of backup models with each request. The messages differ from build to build, and she wonders how many kinds of failure her error handler must recognize.

She is using server-side fallback, a beta feature of the Claude API that retries a refused request on another model, configured through the `fallbacks` field. Mistakes in that field share one shape: each is a 400 response of type `invalid_request_error`. That covers a missing `server-side-fallback-2026-07-01` beta, a model that isn't a permitted fallback, two entries for the same model, a list longer than three, and an entry field that isn't supported.

One branch in her handler can therefore catch the status and type and log the message text, which tells her which part of the request to correct.